A matter workspace, in Anthropic's litigation-legal plugin from the claude-for-legal repository, keeps the context of one client or engagement separate from every other. The `matter-workspace` skill that manages these workspaces calls itself "the thin file-management layer" that makes the separation hold. It is aimed at multi-client practitioners in private practice, whether solo, at a small firm or at a large firm.